Finding the cron builder or reviewing scheduled deployments for Claude Managed Agents starts on one Console page, and a single deployment should sit one path segment below it. The two addresses do not carry equal certainty. The list page is documented, while the per-deployment link follows the same pattern and needs confirming the first time it is clicked. Both appear in `cma-api.md`, the CMA API reference of the launch-your-agent Claude Code skill:

```
https://platform.claude.com/workspaces/<workspace>/deployments
…/deployments/<DEPLOYMENT_ID>
```